**`releases.claude.com`**

`releases.claude.com` is the host that the built-in browser in Claude Desktop on third-party (3P) needs for its site safety check. Admins allow this host through the firewall as part of turning the browser on. When the app can't complete a check for a site, the user can keep browsing that site in the **Browser** pane, but Claude can't read the site or act on it.